**`inferenceVertexWorkforceAuthFlow`**

`inferenceVertexWorkforceAuthFlow` is an enum key, available since Claude Desktop 1.25927.0, that chooses how the identity provider (IdP) sign-in runs for Workforce Identity in Claude Desktop on 3P with Google Cloud's Agent Platform (formerly Vertex AI). It accepts two values: `browser`, the default, which uses the system browser, and `broker`, which uses the OS Microsoft Entra broker. With `browser`, register the redirect URI `http://127.0.0.1:<port>/callback` at your IdP. For Entra, the URI to register is `http://127.0.0.1/callback`.